`sso_provisioning_mode`, of type `provisioning_mode`, reports how organization members are provisioned, resolved to the enforced mode. The Compliance API returns it from `GET /v1/compliance/organizations/{organization_id}/settings` as `jit_advanced`, `jit_permissive`, `login_only`, `scim_advanced` or `scim_permissive`. The just-in-time (JIT) modes are reported only while single sign-on is enabled, and the SCIM modes only while directory sync is enabled. Otherwise the value is `login_only`, regardless of any stored configuration.

```json
{
  "type": "provisioning_mode",
  "name": "sso_provisioning_mode",
  "value": "login_only"
}
```